**`QueryEngineTool` in the multi-document agents recipe**

`QueryEngineTool` wraps a LlamaIndex query engine so that an agent can call it as a tool, with `ToolMetadata` supplying the name and description. The Claude Cookbook recipe "Multi-document agents" (Python, published March 2, 2024) creates two such tools per document, `vector_tool` and `summary_tool`, where `wiki_title` is the document's title:

```python
from llama_index.core.tools import QueryEngineTool, ToolMetadata

query_engine_tools = [
    QueryEngineTool(
        query_engine=vector_query_engine,
        metadata=ToolMetadata(
            name="vector_tool",
            description=(f"Useful for retrieving specific context from {wiki_title}"),
        ),
    ),
    QueryEngineTool(
        query_engine=summary_query_engine,
        metadata=ToolMetadata(
            name="summary_tool",
            description=(f"Useful for summarization questions related to {wiki_title}"),
        ),
    ),
]
```